Passengers type things like "Can dogs come on the island crossing?" into a ferry operator's chat window, and Claude answers from matching policy pages. The developer has been gluing "Search question:" onto each message by hand so the vector reflects that it is a question.

Voyage AI, the third-party embedding provider in this app (Anthropic does not offer an embedding model), already has a setting for that. An embedding is a numerical vector representing a text's meaning. Passing `input_type="query"` makes Voyage AI put `"Represent the query for retrieving supporting documents: "` ahead of the input before embedding it. The text actually embedded is "Represent the query for retrieving supporting documents: Can dogs come on the island crossing?"

With the `voyageai` Python package, the developer sends the plain message:

```python
import voyageai

vo = voyageai.Client()
question = "Can dogs come on the island crossing?"
query_embd = vo.embed([question], model="voyage-4", input_type="query").embeddings[0]
```

The policy pages take `input_type="document"`, which adds a different prefix.